"We feel it has the best taste and decision-making capabilities," etoro CEO Yoni Assia said of Claude Opus, explaining why his team chose it. The decision dates to January 2026, when etoro's engineers concluded that Opus could handle a large share of the initial building. To write most of the code for etoro's new mobile app, they picked two versions, Claude Opus 4.6 and Claude Opus 4.8, and ran them through Claude Code.